Whenever a freelance web developer mentions the word "site", Claude launches into his full publishing procedure, even when he only wanted a typo fixed. The procedure is a Claude Code skill named `publish`, a `SKILL.md` file that Claude uses when it seems relevant.

Claude Code offers two fixes for a skill that Claude uses when it isn't wanted. The first is to make the description more specific, for example replacing "helps with the site" with wording about pushing a finished build live. The second is for anyone who wants only manual invocation: add this line to the skill's frontmatter, its YAML metadata.

```yaml
disable-model-invocation: true
```

He wants to decide for himself when publishing happens, so he adds the line and types `/publish` when a release is ready.